**Q:** Quick check on Zoom RTMS: resolution value 2 means 1280x720, correct?

**A:** Correct. In the `MEDIA_RESOLUTION` enum, 2 is `HD`, at 1280x720. The Zoom plugin's RTMS data types reference, part of the anthropics/knowledge-work-plugins repository, gives four levels, numbered from 1:

| Value | Name | Pixels |
|---|---|---|
| 1 | `SD` | 854x480 or 640x360 |
| 2 | `HD` | 1280x720 |
| 3 | `FHD` | 1920x1080 |
| 4 | `QHD` | 2560x1440 |

`SD` is the only level listed with two possible sizes, while each of the other three maps to one pixel size. The highest level listed is `QHD`, at 2560x1440.